When a project needs a client for the Zoom API, generating one from Zoom's OpenAPI specs means relying on outdated files. The Zoom plugin for Claude, in its OpenAPI reference in the anthropics/knowledge-work-plugins repository, reports that Zoom recommends a different route: its own official API client library. Running the command below adds that library, which is called Zoom Rivet, to a project.

```bash
npm install @zoom/rivet
```